No thinking text comes back by default from models that support Claude's computer toolset (`computer_toolset_20260801`), Claude Opus 5.6 among them. That matters because the coordinates Claude produces while using the computer use tool can be mistaken or hallucinated, and a view of the model's reasoning helps in spotting such problems. A developer who wants that view asks for summarized thinking output by putting `display: "summarized"` in the request's thinking configuration.